**Our Claude support bot writes long answers and customers stare at a spinner. Is shortening the answers the only fix?**

No. When a customer support chatbot built on Claude may produce lengthy responses, streaming is a good option. With streaming, the customer receives the answer progressively, piece by piece, instead of waiting until the entire response has been generated. What it reduces is the perceived response time: the customer has something to read while the rest is still being written. That can improve both user engagement and satisfaction. For example, a car insurance customer who asks for a long explanation of coverage can begin reading the opening lines while Claude continues generating. The Anthropic Streaming API supports this kind of streamed response.